AWS GovCloud (US) accounts, and the standard accounts associated with them, require a conversation with your Anthropic account team before you link them in the Verification Portal. Three other cases need the same contact first:

- The cloud account already has zero data retention (ZDR) or a data retention exemption.
- You offer ZDR to end customers. Plan how to separate eligible traffic before linking anything.
- Another of your Anthropic organizations uses the account, such as the one behind Claude Platform on AWS or Claude Models on Google Cloud (Anthropic managed).